# Troubleshooting three Zoom REST API problems with `build-zoom-rest-api-app`

The partner-built Zoom plugin in the GitHub repository anthropics/knowledge-work-plugins includes a skill named `build-zoom-rest-api-app`. It is a reference skill for server-side Zoom integrations. Its Quick Reference pairs common developer complaints with a short fix and a file to read next. Three of those entries are summarized here.

| Symptom or question | What the skill says | File to open |
|---|---|---|
| "How do I paginate results?" | Use `next_page_token` | `troubleshooting/common-issues.md` |
| "Webhooks not arriving" | CRC validation is required | `examples/webhook-server.md` |
| "Recording download fails" | Use Bearer auth and follow redirects | `examples/recording-pipeline.md` |

**Paging through results.** When results span several pages, request them with `next_page_token`. The skill calls this the recommended approach and describes the alternative, `page_number`, as legacy and being phased out.

**Missing webhook events.** Webhooks are one way an app receives real-time events from Zoom. If none are coming in, check CRC validation first, because the skill states that it is required. The Webhook Server example covers CRC validation along with the signature check.

**Failed recording downloads.** The fix has two parts. The request needs Bearer authentication, meaning the token is presented as a bearer token, and the client has to follow redirects. The Recording Pipeline example shows webhook-triggered downloads, while `references/recordings.md` covers file types and download auth.